In production, `prefix_mismatch_behavior` on the Claude API takes one of two values: `"error"`, or `"drop_block"` as a stopgap. The field decides what happens under preserved thinking, where a thinking block's `signature` records the system prompt, tools and messages that preceded it, and a replayed block no longer matches that record. It applies to Claude Fable 5.2 and 5.1, Claude Mythos 5.2 and 5.1, Opus 5.5+, Sonnet 5.5+ and Claude Haiku 5.5. Write the chosen value into the request explicitly, under the header that enables the field. `"error"` stays out of production while a measured cause of mismatches is unfixed.